For a deeper understanding of foundational AI Fluency concepts, order matters: one course should be finished before the student-focused one is started. The reason is that the Claude Academy course AI Fluency for students touches on those foundations only lightly. The course to complete first is AI Fluency: Framework & Foundations.